**Q: I've shipped a few real-time apps, but not with Zoom. What should I watch for when handling events and state in a Meeting SDK app on macOS?**

Three practices appear in the event and state check of the Meeting SDK macOS 5-Minute Preflight Runbook, from the partner-built Zoom plugin in the anthropics/knowledge-work-plugins repository. One is to correlate meeting and session state changes with participant identity and role, so that each change is tied to who it concerns. Another is to handle reconnect and waiting-room transitions explicitly. The third is to keep callback, promise and event handlers idempotent, meaning that running a handler again has no additional effect; the runbook's stated reason is to avoid duplicate actions.